Claude Platform on AWS offers OpenTelemetry tracing for the Messages API and for Managed Agents, with all Claude models covered in both cases. OpenTelemetry is a vendor-neutral tracing standard that most observability platforms support. It describes a request as a trace made of spans, where each span is one step. The tracing coverage on Claude Platform on AWS matches that of the Claude API, which also includes both APIs on every model.